**Which credential archives a service account in the Claude API?**

An Admin API key will not work for archiving a service account, one of an organization's named non-human identities in the Claude API. The credential that works is an OAuth access token carrying the `org:admin` scope. A caller gets one either by running `ant auth login --scope org:admin` or through a workload identity federation rule. This token requirement belongs to the Archive Service Account endpoint, reached with a POST to `/v1/organizations/service_accounts/{service_account_id}/archive`.